**Turning away clients that lack the organization's settings**

An organization may want its gateway to reject anyone whose copy of Claude Code has not loaded the organization's settings, and to see more about who connects. Claude Code 2.1.340 addressed both. Audit events from the gateway gained sign-ins, plus each request's IP address and user agent. The refusal of requests from clients without the loaded settings is controlled by `managed.require_loaded_settings`.